Keeping a conversation with Claude on Amazon Bedrock going until no further tool is requested takes a repeating process. Each pass delivers the history to Claude, records the reply in that history, and checks why Claude stopped. A "tool_use" stop reason leads to running the tools and appending their output before the next pass, while values such as "end_turn", "max_tokens" or "stop_sequence" cause an exit. This process is the conversation loop for multi-turn tool use.